Marketers who want Claude to help create content, plan campaigns, manage a brand voice, analyze competitors or report on performance can use a plugin that Anthropic built for those five jobs. Cowork, Anthropic's agentic desktop application, is the environment it was mainly designed for, and Claude Code can run it as well. This is the Marketing plugin, found in the anthropics/knowledge-work-plugins repository on GitHub.